An operations manager at a small logistics firm has years of reports, manuals and contracts scattered across several places. Every time a colleague asks a question, she spends twenty minutes hunting for the right file. She wants one way to hook up the places where her documents live and then search across them.

The Claude marketplace on claude.com lists a plugin built for this job: Unstructured Foundation. Its listing describes it in one line: "Connect sources and search processed documents with Unstructured Foundation." The two halves of that line match her two needs. First she connects her sources, meaning the places her documents come from. Then she searches the documents once they have been processed. The plugin's page is at https://claude.com/marketplace/plugins/unstructured-foundation.